With wages due Friday, a cleaning-company owner needs to know what is actually in the account today rather than estimate it. If he banks on Ramp, the cash-flow-snapshot skill in Anthropic's small-business plugin has an answer: Ramp exposes business and treasury account balances with history. That turns the opening balance, the cash on hand when the forecast starts, into a sourced figure, which the skill calls "the difference between a payroll answer and a payroll guess." One caution comes with Ramp data. Reimbursements pulled from it may also live in the owner's expense tool, Expensify. If one of his cleaners' reimbursements appears in both places, the skill's instruction to Claude is to count it once.